**Q: Two things about `list_sessions()` in the Python Agent SDK: how do I page through results, and why do I see sessions from my other git worktrees?**

Paging in the Claude Agent SDK for Python uses two parameters of `list_sessions()`, the function that lists past sessions. `limit` (default `None`) is the maximum number of sessions to return, and `offset` (default `0`) is the number of sessions to skip from the start of the sorted results.

The worktree sessions come from `include_worktrees`, which defaults to `True`. When `directory` is inside a git repository, it includes sessions from all worktree paths. Pass `False` to turn that off.

```python
from claude_agent_sdk import list_sessions

second_page = list_sessions(
    directory="/path/to/project",
    limit=10,
    offset=10,
    include_worktrees=False,
)
```

This call skips the first 10 sessions and returns at most the next 10.